# How a custom drag is built with the Claude Messages API's browser tools

A custom drag in the browser toolset of the Claude Messages API is assembled from a separate press and a separate release. When several tabs are open, a tab listing can come first.

1. **See which tabs are open.** The `list_tabs` tool, whose input type is `BrowserListTabsInput`, reports every open tab along with its tab_id, its title and its URL.

2. **Work out the starting point.** The press location is a `BrowserCoordinateTarget`, an object with `type: "coordinate"` and two numbers. Horizontal distance from the left edge of the viewport goes in `x`, and vertical distance from the top edge goes in `y`. Both have a minimum of 0. They are expressed in viewport pixels, so a position read from a full-viewport screenshot is in the same frame.

3. **Press and hold.** The `left_mouse_down` tool takes a `BrowserLeftMouseDownInput`, presses the left mouse button at `target` and keeps it down. In this example the `tab_id` value is a placeholder:

   ```json
   {
     "target": { "type": "coordinate", "x": 300, "y": 180 },
     "tab_id": "<tab_id>"
   }
   ```

4. **Release.** The `left_mouse_up` tool, with input type `BrowserLeftMouseUpInput`, lets go of the left button at a viewport coordinate. It is the partner of `left_mouse_down` in a custom drag.

The `tab_id` in step 3 names the tab to act on. It is optional and may be a string or null, and leaving it out sends the action to the active tab. The input for the `left_click_drag` tool accepts the same field with the same default.